`/corporate-legal:cold-start-interview` is the command for the first run of Anthropic's Corporate Counsel Plugin.

```
/corporate-legal:cold-start-interview
```

It walks the user through selecting modules (the plugin's practice areas) and then holds a short, targeted interview for each active area. From the answers it writes a modular practice profile, holding only the relevant sections, to `~/.claude/plugins/config/claude-for-legal/corporate-legal/CLAUDE.md`. The configuration stored at that path survives plugin updates.